**Q: Daily code review from Claude Code without me starting it each time. Possible?**

Yes, with scheduled tasks. A Claude Code scheduled task is triggered by a schedule that you set, and setup consists of picking a frequency. Claude can run scheduled tasks in the CLI, in Desktop, or in the cloud. They are best for recurring automation like daily reviews.

The trigger is what separates them from Claude Code's other ways to work away from your terminal. Remote Control depends on you starting or driving a session from claude.ai/code or the Claude mobile app, and Channels react to events pushed from a chat app or your own server. A scheduled task runs on the schedule.